Feedback on changes at a small game studio is uneven: some reviewers hunt bugs, others only comment on naming. The lead programmer wants a written routine for an automated reviewer. The sample `code-reviewer` agent in the `code-quality` example plugin offers one; it appears in the plugin-structure skill of the plugin-dev plugin for Claude Code (anthropics/claude-plugins-official). Its file lists five areas of expertise: bug detection, security analysis, performance, standards compliance and test coverage. The review runs in five steps: an initial scan for obvious issues, line-by-line deep analysis of changed code, context evaluation of the impact on related code, comparison against project and language best practices, and a prioritized list of recommendations. For each file, the output gives an overall assessment, critical issues (must fix before merge), important issues, suggestions and positive feedback. He can start his own agent from `agents/code-reviewer.md`.